**Domain and Ports fields in Claude Tag's Add a domain dialog**

**Domain** and **Ports** are fields in Claude Tag's **Add a domain** dialog, which allowlists a host for Claude to reach with no credential. **Domain** takes the hostname to allow. A wildcard is accepted as the leftmost label, like `*.example.com`, and covers subdomains at any depth but not `example.com` itself. **Ports** is `443` unless the service listens on another port. To allow a vendor's status API at `status.example.org`, an admin enters that hostname in **Domain** and leaves the other fields as they are.